A support engineer has edited the configuration file of her team's Claude Code plugin by hand. Before relying on it, she wants to know whether the file is laid out properly, and she wants to pull out the values it contains.

Such files follow the `.claude/plugin-name.local.md` pattern: YAML frontmatter, the structured block between two `---` lines, followed by a markdown body. The plugin-settings skill that documents the pattern, part of the plugin-dev toolkit in anthropics/claude-plugins-official, ships two development tools in its `scripts/` directory. One is `validate-settings.sh`, which validates settings file structure and so addresses her first question. The other is `parse-frontmatter.sh`, which extracts frontmatter fields and addresses her second. The skill also notes that settings changes require a Claude Code restart, so she exits and restarts after saving her edit.